**Q: Who was allowed to take part in the Claude 4 Invite Sweepstakes? My sister works at Anthropic, so I wondered whether that mattered.**

It could have mattered. Employees of Anthropic, PBC and its affiliates were not eligible for the 2025 Claude 4 Invite Sweepstakes, and neither were their immediate family members. Everyone else had to meet three conditions. You needed a registered Claude.ai account, you had to be at least 18 years of age, and you had to reside in one of the listed locations. That list covered sixteen countries and territories, including the United States apart from Florida, New York and Rhode Island. The sweepstakes was void where prohibited.